**`slack_default` and `default` in the `sources` schema**

`slack_default` and `default` are settings levels in the `sources` schema of the Terraform resource `anthropic_beta_claude_tag_slack_workspace`, which reports where each setting of a connected Slack workspace comes from. The Anthropic Terraform provider's schema lists no nested attributes for `slack_default` under `enabled`, `environment_id` and `guest_policy`, and none for `default` under `environment_id` and `guest_policy`. The channel and workspace levels differ because they carry identifiers, such as `slack_channel_id` and `slack_workspace_id`.

```text
sources.enabled.slack_default
sources.environment_id.slack_default
sources.guest_policy.slack_default
sources.environment_id.default
sources.guest_policy.default
```